Halfway through a twelve-step job, a Python data-cleaning agent hits a `ValueError` from tool input that could not be parsed. The developer catches it and tries looping over the same runner object again. When that fails, they look for a way to read the conversation back out of it and find none.

Both dead ends are properties of the beta tool runner in the Claude API's Python SDK, the helper created by `client.beta.messages.tool_runner(...)` that executes tools and, with `stream=True`, yields a stream per turn. A consumed runner cannot be iterated again, and the Python runner exposes no `params` read.

The fix is a mirrored history: a message list that the agent's own code maintains while iterating. It collects each assistant turn from `stream.get_final_message()` and, for turns that continue, the matching tool results from `runner.generate_tool_call_response()` when that is not `None`. After a `ValueError`, the agent starts a new runner from that list.